For a seminar, a law student needs a short account of what the latest revision to the US children's online privacy rule changed. The Privacy Currency Watch (`references/currency-watch.md`), part of the privacy-legal plugin in Anthropic's claude-for-legal repository and last verified on 2026-05-10, names four major changes in the 2025 Amendments to COPPA (16 CFR Part 312):

- Biometric identifiers and government IDs now count as "personal information".
- Third-party disclosure tied to targeted advertising requires separate verifiable parental consent.
- A written information security program is mandatory.
- Indefinite retention is prohibited.

These are the file's summary, and it lists COPPA among the areas most likely to have moved since model training. It tells readers to verify the points on the FTC's COPPA page, so the student should check there before citing them.